A coding bootcamp runs a chat helper that answers students' questions about AI tools, and a developer is writing its reference answers. One student asked whether Claude's jobs that fan out to many agents can ever avoid having data retained. His draft reply is a flat "never."

The draft drops an exception. Those jobs are workflow runs in Claude Managed Agents: an agent writes a workflow, a program that runs many agents and combines what they return, and the server executes it. The feature, dynamic workflows, is in beta.

Managed Agents, workflow runs included, is not eligible for zero data retention (ZDR). Exactly one exception is listed: self-hosted Managed Agents under Legacy ZDR. A correct answer keeps both halves of that condition, self-hosted and Legacy ZDR. It can add that sessions are stateful resources whose transcripts persist until you delete them.